**Why the text says `[link removed]`**

In beta Managed Agents on Amazon Bedrock, the words an MCP server attaches to a link it wants a person to open are scrubbed by the service. A single word reads `[link removed]` when it held the link's host. The whole text reads that way when some other word carried a possibly secret part of the link. What remains should be shown unformatted, with no address turned into a hyperlink. This text, empty if the server sent none and capped at 10,000 characters, is the `message` of a `type: "url"` request on `agent.mcp_elicitation`.